**An agent session is looping on a task and I want it gone for good. I'm on Claude Models on Google Cloud (Anthropic managed). What order do I do things in?**

Interrupt the Managed Agents session first and clean it up afterward:

1. Send the running session a `user.interrupt` event. Send it by itself, with no other events alongside it.
2. Wait until the session is `idle`.
3. Archive or delete the session.

Pulling the IAM role from whoever created the session won't help. On Claude Models on Google Cloud (Anthropic managed), access is checked when the session is created and not while it runs, so the session continues even after its creator's access has been revoked.